**Built-in and custom output styles in Claude Code**

Output styles in Claude Code are instructions that set Claude's role, tone, and response format for a whole session. Claude Code includes built-in styles, such as the Concise style for shorter responses. You can also write your own, for example a custom style that answers every question with a diagram first.